"Know better" is etoro's rebrand, launched in ten weeks versus 6+ months according to Anthropic's case study. It had to cover more than 22 websites and the localized work beneath them, compliant in every territory. Working with brand-implementation partner Curious Endeavor, etoro's teams ran research and strategy on custom methods built with Claude, and used Claude Design to build pages and components in Figma.